With no SDK in the picture, an Amazon Bedrock API key (bearer token) travels to the `bedrock-mantle` endpoint in a request header. Either of these forms works:

```
x-api-key: <token>
```

```
Authorization: Bearer <token>
```

Strip out whatever was there for signing, such as `--aws-sigv4` and `-u` in cURL or an `x-amz-security-token` header. If you later move the same call to Claude in Amazon Bedrock into the client SDK, supply the token by setting the `AWS_BEARER_TOKEN_BEDROCK` environment variable.